For a worst-case budget, a developer at a puzzle-magazine syndicate sorts Claude's bulk prices from high to low and takes the top row. The result looks alarming. That top rate in the Message Batches API price table, $7.50 / MTok input and $37.50 / MTok output (MTok is one million tokens), belongs to two retired models.

Claude Opus 4.1 is retired, except on Claude Models on Google Cloud (Google managed) and Bedrock. Claude Opus 4 is retired, except on Claude Models on Google Cloud (Google managed). "Retired" means a model may still be available on other cloud platforms.

A new project on the Claude API gets a more useful ceiling by dropping the retired rows first. The next highest batch rate is $5 / MTok input and $25 / MTok output, charged for Claude Fable 5.1 and Claude Fable 5, among others.